While writing token checks for his company's OAuth 2.0 server, Jun takes a shortcut. He treats the audience as a plain string and lets through anything that begins with his server's hostname. The tokens in question are the identity tokens Claude presents through a Claude Tag authorization server connection.

Both parts of the shortcut need fixing. The `aud` claim is a JSON array with one element, for example:

```json
{ "aud": ["https://auth.example.com"] }
```

His server should accept only that exact audience value, and refuse other addresses even when they are on his own host.

The value to compare against is in the **Audience** row of the **Set your authorization server to accept these values** card, shown in the **Connect an authorization server** flow. Jun should copy it into his verifier, since a hand-typed version may differ from what the console stores.